Anthropic's 2026 Agentic Coding Trends Report makes two related predictions under Trend 7. First, domain experts, the hands-on people who understand problems deeply, will gain confidence in using agents to initiate solutions themselves, which removes the bottleneck of filing a ticket and then waiting for development teams. Second, productivity gains will extend across entire organizations: problems not worth engineering time get solved, experimental workflows become trivial to attempt, and manual processes get automated.